After a team reorganization, a Claude Enterprise (claude.ai) administrator may need a new group, a new name for an old one, and a retired one gone. The Claude Admin API does each: `POST /v1/organizations/rbac_groups` creates, `POST /v1/organizations/rbac_groups/{rbac_group_id}` renames, and `DELETE /v1/organizations/rbac_groups/{rbac_group_id}` deletes. Checking the result, including the custom roles attached to each group, takes a `GET` on either of those two paths. Claude Console organizations do not have these endpoints.